**`eager_input_streaming` and the accumulation contract**

`eager_input_streaming` is an optional field on a user-defined tool in the Claude Messages API. Setting it to `true` on a streaming request turns on fine-grained tool streaming, a stable feature available on every model. The field does not change how a client collects the tool's input: the accumulation contract matches standard tool-use streaming, so fragments are concatenated and then parsed either way. It does change what can be assumed about the result. The server sends the fragments without validating them, so the accumulated string might not be valid JSON.